A fashion label's fabric-sourcing plugin has been uploaded several hundred times, and a developer's Python script should print the whole history. She worries that asking for 50 items will cut the list short, and she is unsure which end holds the newest build.

The Plugins API for Claude Enterprise organizations orders `GET /v1/organizations/plugins/{plugin_id}/versions` by `created_at` descending. The first item is the version that the plugin's `latest_version_id` names. `limit` accepts 1 to 1,000, and iterating over the Python SDK's result fetches further pages as needed, so this loop covers every version:

```python
client = anthropic.Anthropic()
plugin_id = "plugin_01Hq3vX8kZcN2mB7pR4tY9wL"

for version in client.organization.plugins.versions.list(plugin_id, limit=50):
    print(f"{version.id}: {version.manifest_version}")
```

The key needs the `read:plugins` scope. The first item is the newest version, which is not always the one members have, and the plugin's `served_version_id` identifies that one.